# Troubleshooting: grouped rows don't match the total in the Claude Enterprise cost report

**Applies to:** the legacy endpoint `GET /v1/organizations/analytics/cost_report` (Claude Enterprise plan, API key with `read:analytics`). New integrations should use `GET /v1/organizations/analytics/cost`.

**Team rows add up to more than the organization spent.** Grouping by `rbac_group_id`, the RBAC group or team, uses any-membership semantics. Someone who belongs to several groups contributes all of their usage to each group's row, so the named rows overlap. The one row with a null `rbac_group_id` is the unassigned row, for users in no group on that UTC day. Run the same query without `group_by[]` to get the true organization total.

**Rows for a large dimension add up to less than the total.** A bucket reports its top 100 groups at most. Anything beyond the cap has no row, and there is no remainder row. Omitting `group_by[]` returns a single combined row for each bucket that has data.

**Slack user rows fall short of the Claude Tag total.** `claude_tag_user_id` holds a Slack user ID rather than a claude.ai one, and it is null when Claude Tag (Claude in Slack) usage isn't attributed to a single user. Examples are `monitoring` usage and `proactive` usage initiated by Claude. It is also null for usage that isn't Claude Tag. Adding `group_by[]=rbac_group_id` or the `rbac_group_ids[]` filter is not an option here, because neither can be combined with `claude_tag_user_id`.

**The same day shows different numbers in two pulls.** The data typically refreshes every 4 hours, and values can be revised as late events arrive and reconciliation runs. Revisions can continue until about 7 days after the usage's calendar month ends, which is about November 7 for usage on October 1.